**Matching a turn to the right background task run (TypeScript Agent SDK)**

Checking `task_id` alone can't tell you which execution of a background task a turn came from, because Claude Code reuses that ID across runs, as happens when a subagent is resumed. Timing doesn't settle it either, since a late notification can land while the following run is already under way. Each run instead gets a distinct `run_id`, and a late notification keeps the ID of the run that raised it. With TypeScript Agent SDK v0.3.292 or later, a notification delivered as a user message exposes that ID on its `task-notification` origin as `runId`, which is the field to compare.